Three kinds of authority should stand behind each piece of AI-generated instructional material: validated academic standards, learning science research and high-quality instructional materials. An output should trace back to these directly instead of approximating them, and it should be explainable. That is the goal Learning Commons and Anthropic state for the evaluation rubrics they keep in the `evals` directory of the GitHub repository anthropics/k12-teacher-skills.